Windsor.ai for Paid Media does more than create campaigns and report on them. Its Claude marketplace listing says the plugin can also set budgets and bids. The listing further says it can add negative keywords, meaning search terms an advertiser excludes from triggering ads, and it names Google Ads as the platform for that. The plugin is made by Windsor.ai and works from Claude through Windsor.ai.